**Q: I assumed that once Givebutter is hooked up to Claude, Claude works from a synced copy and can see everything in our organization's data. True?**

A: No, on both points. With the Givebutter app from the Claude marketplace, Claude retrieves each answer directly from your live Givebutter data. Access is also bounded by the account you connected: the app respects your existing Givebutter account permissions, and the listing says Claude "can only access what your connected account can see." If that account cannot view certain donor records or campaigns in Givebutter, Claude cannot reach them through the app either.